**Q: Reviewing a teammate's pull request for our Claude Managed Agents client (Ruby SDK). Their `session.status_idle` branch has a conditional `break`. Why not simplify it to a plain `break`?**

A: Keep the condition. A session emits `session.status_idle` when it stops working, and one reason it stops is that it needs something from your code, such as a decision on a paused tool call. The event's `stop_reason.type` tells you which case you're in, and `:requires_action` means the session is waiting on the client.

```ruby
stream = client.beta.sessions.events.stream_events(session.id)

stream.each do |event|
  case event.type
  in :"session.status_idle"
    break unless event.stop_reason.type == :requires_action
  else
    # other branches omitted
  end
end
```

With that line, the loop stays on the stream during a `requires_action` idle and exits for any other stop reason. A plain `break` would walk away from a session whose work is unfinished.